**Q: My hunch is that a checker agent helps less on creative work, where judging an idea is about as hard as coming up with it. Fair?**

That matches a limitation Anthropic names in its April 2026 article "Multi-agent coordination patterns: Five approaches and when to use them." The generator-verifier pattern, in which one agent produces an output and a second agent accepts or rejects it, assumes that generation and verification are separable skills. If evaluating a creative approach is as hard as generating one, Anthropic says, the verifier may not reliably catch problems. Anthropic recommends the pattern for cases where output quality is critical and evaluation criteria can be made explicit, with fact-checking and rubric-based grading among its examples.